A developer building a legal research assistant on Claude Opus 5.6 finds two settings that both seem to govern how hard the model works, and she can't tell which to change to shorten responses. In the Claude Messages API they have separate jobs. The `thinking` parameter decides whether Claude reasons in thinking blocks before it answers. The `effort` parameter decides how much work goes into the entire response, covering text, tool calls and any thinking. The two connect in adaptive thinking mode, where Claude determines when and how much to think: there, effort also shapes how frequently and how deeply it thinks. Her goal concerns the whole response, so she changes effort in the Python SDK:

```python
import anthropic

client = anthropic.Anthropic()
response = client.messages.create(
    model="claude-opus-5-6",
    max_tokens=4096,
    messages=[{"role": "user", "content": "Outline the elements of a contract."}],
    output_config={"effort": "medium"},
)
```